**Q: I destroyed my Claude apps gateway AWS Terraform stack, and re-applying fails on a secret name conflict. The old secrets are still holding their names?**

A: Yes. The module's three Secrets Manager secrets have fixed names, and a secret deleted with the default 30-day recovery window keeps its name reserved, so `terraform apply` fails until the window elapses.

With `deletion_protection = false`, destroy deletes them immediately (`recovery_window_in_days = 0`). If you destroyed a deployment that still had `deletion_protection = true`, or an older copy of this anthropics/claude-code module, clear the scheduled deletions before re-applying:

```bash
for s in gateway-postgres-url gateway-jwt-secret gateway-oidc-client-secret; do
  aws secretsmanager delete-secret --secret-id "$s" --force-delete-without-recovery
done
```